Every interaction with an AI system gives a person a chance to sharpen their skills and understand the work more deeply. Nobody masters those skills overnight; they grow through deliberate practice of Delegation, Description, Discernment, and Diligence, the four competencies known as the 4Ds. This is how Claude Academy's course "AI Fluency: Framework and Foundations" says that AI fluency is built.